Each number in a pitch deck should trace back to where it came from, with the name and publication year recorded and footnote numbers assigned to special notes. The data must also hold together: totals and subtotals add up, comparisons share time periods, historical figures come before projections, and the split between included and excluded segments is coherent. The pitch-deck skill in Anthropic's anthropics/financial-services repository groups these checks as Source Attribution and Logical Consistency in its Mapping Verification Checklist.